A developer at a travel-booking company has been asked to pull search data from Ahrefs into an internal dashboard. Before writing any code, he has questions. Which access does his team have? Which endpoints is the account allowed to call? How much of the allowance will the requests use, and what do the license terms permit?

The `ahrefs-api-readiness` skill addresses this planning stage. It is one of twelve read-only Agent Skills in Ahrefs Skills - Automations.app, a plugin in the Claude marketplace on claude.com. The skill plans read-only Ahrefs API use and takes four things into account: permissions, endpoint entitlements, usage units and licensing. Those four topics line up with his four questions.

The plan it makes is for read-only use, which fits a dashboard that only displays data. He installs the plugin with "Add to Claude" on its marketplace page.